**Q: I've been a bookkeeper for years, and before I let any assistant near a client's ledger I want to know what it can't touch. What is off limits for Claude through the Taokeh connector?**

Four actions have no tool in the Taokeh connector. It has no tool that posts to the ledger, none that changes a posted document, none that deletes anything, and none that sends an email. What Claude can do in Taokeh, the accounting software for Malaysian small businesses, is read the live books and file pending drafts. Posting happens only when someone in the company checks a draft against the original and approves it in Taokeh.